# Worked example: three questions, two prompts, two scores

The Claude Academy course on Claude with Amazon Bedrock illustrates prompt evaluation with a small case that can be followed from input to result.

The prompt under test, called v1, has one input:

```python
prompt = f"""
Please answer the user's question:

{question}
"""
```

Since the question is the only thing that varies, the evaluation dataset (the sample inputs used for testing) consists of three different questions. Each one is merged into the template to form a complete prompt, each prompt is sent to Claude, and the responses are collected until every record has been run.

Next, each question-answer pair goes to a grader, the component that evaluates the quality of Claude's response and assigns a score, typically from 1 to 10. The example scores are:

| Question | Response | Score |
|---|---|---|
| What's 2+2? | "2 + 2 = 4" | 10 |
| How do I make oatmeal? | oatmeal instructions | 4 |
| How far away is the Moon? | information about the distance | 9 |

Averaging the three scores turns them into one overall performance metric for the prompt version. For v1, the scores 10, 4 and 9 give 7.66.

Prompt v2 keeps the same template and adds one line after the question: "Answer the question with ample detail". Run through the same pipeline, v2 averaged 8.7 in the example. The rise from 7.66 to 8.7 suggests that the added instruction improved performance across these three test cases.